The host folder `./sessions` holds the persisted contents of the container's `/data` directory in the Tier 1 hybrid setup of Anthropic's claude-cookbooks repository, the local Docker path that runs the research agent behind a server. Because of this mount, the container can be stopped and started again with the command below, and the agent still has its conversation context when another follow-up message arrives.

```bash
docker compose up
```